**Adding a constraint at the moment a tool call is pending**

*Session's idle at `stop_reason: requires_action` in Claude Managed Agents, and I want a new rule in place before the agent continues. Send the `system.message` first, then the tool result?*

That order is rejected. While the session is blocked on `user.custom_tool_result` or `user.tool_confirmation`, a `system.message` is accepted only when it trails a tool result event in the same request. Put the tool result event first in the request's events and the `system.message` after it.

Sent alone, or alongside a `user.message`, the `system.message` is rejected until the pending tool events are resolved. Async tools are the exception: with them, it can also follow a `user.message` in the same request. The agent's primary model must support `system.message` in every case.